**Q: The awarded vendor bid has price breaks on either side of my quantity. I assume the Claude for Manufacturing quote-build skill splits the difference?**

A: It doesn't. A sourced outside-processing line is one where `supplier-quote-request` ran a sourcing event and the buyer recorded a decision. On such a line, a quantity that no awarded break covers is named, never interpolated. Two other problems are flagged on the line: an MOQ (minimum order quantity) above the quote quantity, and an expired validity. If a bid exists but has no selection record, meaning no recorded buyer decision, the quote-build skill cites it as "a supplier quote, not awarded".